`allow` and `deny` are the answers an application can give when a Claude Managed Agents tool call pauses for approval, which can happen under the `auto` permission policy:

```typescript
permission_policy: { type: "auto" }
```

The application sends its answer from the loop that streams the session's events. `deny` is the required choice for a run that no person is watching. `allow` must never become a blanket reply applied to every paused call.